**The `change_risk` example classifier**

`change_risk` is an example custom classifier for Claude Approvals (public beta, Team and Enterprise plans). It asks an Opus model to rate how risky a pull request is. The `prompt` defines each rating and settles ties in favor of the higher one, and the single output, `risk`, lists its `values` from least to most.

```yaml
# .claude/classifiers/change_risk/def.yml
version: 1
description: "How risky is this change to ship?"
model: opus
prompt: |
  Rate how risky this change is to ship.
  high: it touches sign-in, billing or a data migration.
  medium: it changes behavior a user can see.
  low: anything else.
  When two ratings fit, pick the higher.
outputs:
  risk: { type: ordinal, values: [low, medium, high] }
```